Since laptops keep connecting after each Claude Desktop update, Anders, a sysadmin at a shipping firm, has let host maintenance slide to a monthly batch. Sessions on his Linux hosts start fine with slightly older preinstalled copies, so he sees little reason to hurry.

A working connection doesn't mean the host is current. With `sshHostProgramsPreinstalled` on, SSH remote sessions run the remote server and Claude Code that an administrator installed, and Claude Desktop 19.39161.1 or later can fall back to an older version that it accepts. Until Anders installs a new release's two programs, a host can lack fixes that the devices already have, security fixes included.

The fallback can also end abruptly. A release with an urgent fix can stop accepting older copies, which leaves updated devices unable to connect. Anders should install such a release's programs at once, and every other release's programs soon after it ships.